An `allow` statement in Claude for Office `access_policies` creates an allowlist. The first `allow` written for an (action, resource type) pair flips that scope to default-deny. From then on, only files matching an `allow` statement's identifiers pass, and unlabeled files no longer pass either. A matching `deny` still wins over a matching `allow`. This statement runs the add-in only on two approved labels:

```json
{
  "effect": "allow",
  "action": "addin.access",
  "resource": {
    "type": "open_file",
    "identifiers": [
      { "type": "mip_label_guid", "equals": "<general-guid>" },
      { "type": "mip_label_guid", "equals": "<public-guid>" }
    ]
  }
}
```